Before launch, the operations lead at a laundry pickup service gives the C# team two requirements for its Claude-powered scheduling assistant: keep a written record of outgoing requests, and show those requests in the tracing system that the other services use.

The Anthropic C# SDK meets the two requirements in different ways. It has no logging option, so there is no setting to switch on for the written record. The team writes a middleware with `Handler.Create()` and sets it in `Handlers` when creating the client, and that middleware logs the requests.

Tracing goes through OpenTelemetry. The application adds the SDK's sources to its OpenTelemetry tracer provider with this call:

```csharp
AddSource("com.anthropic.sdk.csharp*")
```

Once those sources are added, the SDK emits one span for each request that it sends to the Claude API. The asterisk at the end is part of the string.